**Organization tag on an Azure Key Vault key for Claude CMEK**

The organization tag has the form `anthropic-org-<ORGANIZATION_UUID>=true`, where the placeholder is your Anthropic organization ID in lowercase, without the `org_` prefix. Claude's verification of a customer-managed encryption key (CMEK) in Azure Key Vault fails when this tag is missing. A key that already exists in your vault can serve in place of a new one, provided that it carries the tag and is a supported type: 256-bit `oct-HSM`, or `RSA-HSM` or `RSA` at 3072 bits or larger.